**A day whose messages all land in `sessions`**

Even when a chat's message on a given day is tallied under `sessions`, the chat still adds to that day's conversation count on the `chat` side. That is why conversation totals could grow, while session totals could grow or, for some users, shrink. The two fields are `chat.distinct_conversation_count` and `sessions.distinct_session_count`, both inside `chat_cowork_unified_metrics`. The Claude Enterprise Analytics API's List User Activity endpoint started reporting them this way with the new session rule of November 20, 2026, which reached chats gradually.